A consultancy builds the same procurement agent for several clients, each on a different cloud, and some want it running on their own servers. The agent must recall supplier history between sessions, and the architect needs to know where that works.

The feature is the Claude Managed Agents memory store, a collection of text documents that persists across sessions. It is in beta on four platforms: the Claude API, Amazon Bedrock, Claude Platform on AWS, and Claude Models on Google Cloud (Anthropic managed).

Self-hosting narrows the choice. On Claude Platform on AWS, a session on a self-hosted environment can't attach a memory store, and Claude Models on Google Cloud (Anthropic managed) doesn't support stores for such sessions either. A client on one of those two platforms has to choose between a self-hosted environment and memory stores. Bedrock clients reach stores through service-run memory tools, configured per AWS's documentation.